**How the filing gate works for non-lawyers in the brief-section-drafter skill**

The brief-section-drafter skill in Anthropic's claude-for-legal repository (litigation-legal plugin) places a check in front of filing a brief. Drafting does not require it. The check runs at the filing step regardless of who triggers that step, and it proceeds as follows.

1. **Read the role.** Claude is told to open `~/.claude/plugins/config/claude-for-legal/litigation-legal/CLAUDE.md` and read `## Who's using this`. The remaining steps apply if the Role is Non-lawyer.

2. **Explain the stakes.** The warning says that filing has legal consequences. The brief becomes the record, it binds the client on the arguments and facts asserted, and a Rule 11 or equivalent certification attaches to the signature.

3. **Ask about review.** The question is "Have you reviewed this with an attorney?" Without an explicit yes, the draft is not treated as filing-ready.

4. **If the answer is no, prepare a 1-page summary for an attorney.** It covers:
   - the section drafted and its tie-in to the case theory
   - the authorities relied on
   - unresolved `[VERIFY]`, `[UNCERTAIN]` and `[CITE NEEDED]` markers, which flag unconfirmed facts, unconfirmed legal propositions and missing cites
   - what could go wrong: a factual misstatement, an unsupported citation, or an argument outside the theory
   - what to ask the attorney before filing

5. **Point to a referral route.** For someone who needs a licensed attorney, solicitor, barrister or other authorised legal professional, the skill names the professional regulator's referral service as the fastest starting point. That means the state bar in the US, the SRA or Bar Standards Board in England & Wales, the Law Society in Scotland, Northern Ireland, Ireland, Canada or Australia, or the equivalent in another jurisdiction.